**Mid-session, Claude Code printed "Plugins changed. Run /reload-plugins to activate." Do I have to do that right now?**

You don't have to. The message `Plugins changed. Run /reload-plugins to activate.` can appear when Claude Code syncs a plugin change from your claude.ai account into an interactive session, meaning a synced plugin was added or removed. Synced plugins appear in terminal sessions on Claude Code v2.1.273 or later.

You have two options. To load the change immediately, run the command in the session that showed the message:

```text
/reload-plugins
```

Or leave it alone, and the change loads the next time you start Claude Code.